**Token counting for PDFs**

Token counting is the Claude API feature you can use to estimate what a specific PDF will cost to process. General figures exist: a page typically takes 1,500–3,000 text tokens, and its image takes at most 1,568 visual tokens on every model. Because the text figure shifts with content density, token counting is the way to base an estimate on your own documents.